Priya builds internal tools for a logistics firm. Her deploy script registers a new reusable capability for Claude by assembling HTTP requests by hand, and then it parses raw JSON to confirm that the record exists.

The Anthropic Python SDK covers both steps with its beta Skills methods under `client.beta.skills`. Calling `create(**params)` sends POST /v1/skills and gives back a `BetaSkill` object. Calling `retrieve(skill_id)` sends GET /v1/skills/{skill_id} and returns the same `BetaSkill` type, so one piece of code can handle the result of either call.

```python
# client: Anthropic Python SDK client; params: the request parameters
created = client.beta.skills.create(**params)     # BetaSkill
fetched = client.beta.skills.retrieve(skill_id)   # BetaSkill
```

Priya passes the skill's identifier as `skill_id` when she fetches it. Both methods sit in the `beta` namespace, so her calls start with `client.beta`.